**Feedback on hits and misses**

Two moments call for feedback while Claude is running continuing work: when it brings up something useful, and when it overlooks something. In either case the person comments in the thread and saves the pattern. This habit of correcting Claude as it goes is the fourth and last step of handing an ongoing job to Claude Tag.